**Connecting Linux and WSL installs of Claude Code to Claude for Government**

An agency with Linux workstations, or with Windows devices running Windows Subsystem for Linux (WSL), has one file location to remember for Claude Code's managed settings, the system-level configuration that enables Claude for Government sign-in (early access). On Linux, an administrator writes the file as root. Under WSL, Claude Code looks for it separately within every distribution, unless the settings are inherited from Windows through `wslInheritsWindowsSettings`. In both environments the location is:

```text
/etc/claude-code/managed-settings.json
```